**Single-cause diffs and re-measurement**

A single-cause diff changes exactly one source of preserved-thinking prefix mismatches, meaning one way in which a Claude API harness edits history before a replayed `thinking` block. After each such diff, measure again before starting on the next cause. Bundling is the failure mode this avoids: when two causes are fixed in the same diff, their effects cannot be attributed separately, and neither fix can be reverted without the other.